**`AADSTS53003` with the local Microsoft 365 connector**

`AADSTS53003` means "blocked by Conditional Access". With the local Microsoft 365 connector in Claude Desktop on 3P, it occurs when a device-compliance policy evaluates a sign-in that carries no device claim. Tokens from brokered sign-in, which goes through the OS identity broker on Windows and macOS, carry that claim. The fix is to meet the brokered sign-in requirements for the platform and then restart Claude Desktop.